`execute_office_js` is the Claude for M365 tool that runs scripts Claude wrote. In a custom OpenTelemetry collector, which Claude Enterprise organizations and direct-provider deployments can configure, filtering `agent.tool_execution` spans on `tool_name` `execute_office_js` shows every script that ran, including those that changed the document. Avoid relying on `tool.accept_decision` `auto_accept` alone: a filter or alert built that way misses every script run in "Ask before edits" and "Accept all edits" mode, where scripts are usually recorded as `deferred`.